**What must the flow directory prove on its own?**

*I'm handing off an eval hill-climb on a Claude app before I go on leave. Whoever inherits it gets `.claude/hillclimb/<flow>/` and none of my conversation with the agent. What has to be in there?*

Enough to verify every number behind the variant recommendation without the chat history. The checkable record is `report.html`, `narrative.md` and the `vN/` files. Where a metric goes depends on its kind:

- Per-row metrics belong on the result rows, in the status table and in the report.
- Aggregates computed across cases, such as inter-rep consistency, go in a per-variant comparison table in `metrics.md`, which the full report viewer renders.

A prose description of an aggregate comparison isn't enough, because the record has to carry the comparison table itself.